Not every boolean Claude Code setting in the Claude Compliance API has an identifier ending in `_enabled`. The settings for disabling Anthropic compute, allowing session pool moves and hiding managed environments all report `previous_value` and `current_value` as true, false or null, yet none of their names has that suffix. When an organization changes one, `GET /v1/compliance/activities` lists a `ClaudeOrganizationSettingsUpdated` activity whose `updates` include `"claude_code_disable_anthropic_compute"`, `"claude_code_allow_session_pool_moves"` or `"claude_code_hide_managed_environments"`, respectively.